Data shape and behavior live in separate classes when you write a tool for Claude with the Anthropic Ruby SDK. The shape goes in a subclass of `Anthropic::BaseModel`, one `required` line per field. The behavior goes in a subclass of `Anthropic::BaseTool`, which points to the shape with `input_schema` and defines `call`. In this two-operator calculator, the values arrive as `expr.lhs`, `expr.rhs` and `expr.operator`:

```ruby
class CalculatorInput < Anthropic::BaseModel
  required :lhs, Float
  required :rhs, Float
  required :operator, Anthropic::InputSchema::EnumOf[:+, :-]
end

class Calculator < Anthropic::BaseTool
  input_schema CalculatorInput

  def call(expr)
    expr.operator == :+ ? expr.lhs + expr.rhs : expr.lhs - expr.rhs
  end
end
```